**Which model can cache a 900-token prompt?**

A 900-token prompt falls short of the 1,024 tokens that Claude Sonnet 4, Sonnet 4.5, Sonnet 4.6 and Sonnet 5 require for caching, and far short of the 4,096 that Claude Haiku 4.5 requires. Claude Sonnet 5.6 can cache it. A 400-token prompt would still be too small there, because the minimum cacheable prompt for prompt caching on Claude Sonnet 5.6 is 512 tokens.